**`safety_flagged` in the claude-for-manufacturing downtime record**

`safety_flagged` is a required boolean in the downtime record of the claude-for-manufacturing plugin, and it defaults to nothing. The `breakdown-diagnosis` skill must surface a safety implication before any diagnosis, and the contract says that ordering has to survive the handoff. As a result, the consumer, `daily-production-report`, leads with a safety-critical stoppage. Such a stoppage cannot appear in a production report as an ordinary line ranked by minutes.